"I clicked through the Console wizard and now I have a handful of IDs. Where do they go?" asks the only backend developer at a veterinary appointment service. Her GitHub Actions job needs to call the Claude API to summarize release notes.

She is setting up Workload Identity Federation (WIF), in which the job trades a GitHub-signed identity token for a short-lived Anthropic access token. The IDs go into the job's environment variables, where the Anthropic SDK finds them:

```yaml
env:
  ANTHROPIC_FEDERATION_RULE_ID: fdrl_...
  ANTHROPIC_ORGANIZATION_ID: 00000000-0000-0000-0000-000000000000
  ANTHROPIC_SERVICE_ACCOUNT_ID: svac_...
  ANTHROPIC_WORKSPACE_ID: wrkspc_...
  ANTHROPIC_IDENTITY_TOKEN_FILE: /tmp/gha-jwt
```

The federation rule (`fdrl_...`) decides which workflow runs may authenticate, and the service account (`svac_...`) is the rule's target. The organization ID is a UUID. `ANTHROPIC_WORKSPACE_ID` is required when the rule covers multiple workspaces. The last variable names the file into which an earlier step writes GitHub's token.